**Question: Claude left a little note on my pull request instead of reviewing it. What is that, and can it be switched off?**

That note is a tip comment from Claude Code Review. Claude posts this short comment on a pull request when no review starts, and it says why and what to do next. In a repository set to **Manual (@claude review)**, for example, the tip explains how to request a review with a comment.

The setting that controls these comments is **Show tips on pull requests**, and it is on by default. Turning it off stops Claude from posting tip comments.